Four CRM (customer relationship management) products get their own skill in one Claude marketplace plugin. Analyzing and updating Pipedrive falls to `pipedrive`, and analyzing and updating Salesforce falls to `salesforce`. HubSpot CRM and marketing data is analyzed by `hubspot`. For a GoHighLevel account, `gohighlevel` analyzes data such as appointments, campaigns, lead sources, contacts, opportunities, pipeline stages and deal value. All four skills operate through Windsor.ai and belong to the Windsor.ai for CRM plugin.